**Q: My parser for the Compliance API Activity Feed has an allowlist of known event types and values and throws away the rest. That's the safe design, right?**

That design works against you here. A handler for the Compliance API Activity Feed should pass through every activity `type` and every field value that it does not recognize.

Security posture activities, which record attestations about security controls, show why. If `org_security_control_attestation_updated` is missing from your list, the parser discards these activities even though the feed delivered them. The rule covers values inside an activity too. One activity might carry `control` set to `directory_sync_enabled`, `action` set to `attested` and `status` set to `accepted_risk`. When your handler meets a value in such a field that it has no mapping for, it should still forward the activity to your SIEM.